**Splitting tool definitions out of an agent file**

Tool definitions for a Claude API agent can sit in their own YAML or JSON files, each holding a single tool or a list. To pull them in with `ant apply` (`ant` CLI 1.30.0 or later), add a path or a glob like `./tools/*.json` to the agent's `tools` list, and the contents land where that entry stands. Such an entry refers to file contents rather than to a resource. Location matters: a file that would also be read as an agent is refused for insertion, which is why tool files go in a subdirectory like `agents/tools/`.